When every member of an organization is blocked from Claude's Microsoft 365 connector, even those on the company network or VPN, a network-based policy may be the cause. Claude's servers send the requests, and Anthropic's testing showed them always appearing to originate from Anthropic's IP ranges regardless of the member's whereabouts. Sign-in frequency policies have the same problem, and excluding Anthropic's IP ranges is an available option. For work or school accounts, Conditional Access location and network restrictions are an unsupported policy type.